A board-game marketplace is rebuilding its cloud layout, and an engineer drafts a runbook for updating where the Claude Console organization's data is kept and which encryption keys protect it. The runbook has a blank line for the credential.

In the Admin API, requests that change data storage or protection are sensitive actions. By default they take an access token with the `org:admin` scope, not an API key. Under `https://api.anthropic.com/v1/organizations`, they include:

```
POST /external_keys
POST /external_keys/{external_key_id}
POST /external_storage
POST /external_storage/{external_storage_id}
POST /external_storage/{external_storage_id}/activate
POST /providers/google/projects/{project_number}/data_controls
```

The first two create or change an external key. The next three create, change or activate External Storage. The last sets the encryption keys or buckets for Claude Models on Google Cloud (Google managed). The engineer writes "`org:admin` access token" beside every step.